**Listing vaults in Claude Managed Agents: sort order? One response or several?**

Newest first, and paginated. The most recently created vault comes at the top, and a single response may not contain everything, so code that needs the full set has to go through the pages. Listing credentials, the stored third-party logins that a vault groups for one end user, behaves the same way: paginated, with the latest records leading. Both kinds of list leave out archived records by default; pass `include_archived=true` to have them returned. Vaults are in beta on every model, and the requests need the `managed-agents-2026-04-01` beta header.